**Which role does the spending dashboard need?**

Before building a dashboard of tokens and dollars, a developer at a bird-identification app has to file an access request with the cloud team. The app uses Claude Models on Google Cloud (Anthropic managed), and the form asks for an exact role name.

The name is `roles/claude.admin`. It is the only predefined role that grants the permissions for the usage and cost analytics endpoints and the legacy usage report on this platform. The beta analytics endpoints need `usageAnalytics.list` for `GET /v1/organizations/analytics/usage` and `costAnalytics.list` for `GET /v1/organizations/analytics/cost`.

Two more conditions apply. The dashboard authenticates with Google Cloud credentials, as Admin API keys don't work there, and it sends requests to the organization-level base URL. The legacy usage report, `GET /v1/organizations/usage_report/messages`, is reached the same way. The platform has no legacy cost report.